`defaultModel`, the Claude Desktop on third-party (3P) key for choosing a default model (version 20.24353.0 or later), is ignored in three cases. First, when `inferenceModels` is set, the first entry of that list is the default model. Second, the key has no effect when the provider doesn't offer the named model or the administrator has turned that model off. Third, a family name such as `sonnet` or a display name such as `Opus 5.5` is ignored, unless some model has exactly that ID.